**The `environment_variable` vault credential**

`environment_variable` is an `auth.type` in the Claude API's beta endpoint `POST /v1/vaults/{vault_id}/credentials`. It requires `secret_name` (the environment variable's name), `secret_value` and `networking` (the outbound hosts the secret is substituted on). `secret_value` is the secret substituted into the agent's outbound requests. It holds 1 to 4096 characters with no control characters, is write-only and is never returned in responses.

```json
{
  "auth": {
    "type": "environment_variable",
    "secret_name": "EXAMPLE_API_KEY",
    "secret_value": "YOUR_SECRET",
    "networking": {
      "type": "limited",
      "allowed_hosts": ["api.example.com"]
    }
  }
}
```